The `--cloud` flag of the Claude Code CLI does one of two things, depending on what accompanies it. Given a task description, it creates a new cloud session on claude.ai for the current repository:

```bash
claude --cloud "Fix the authentication bug in src/auth/login.ts"
```

Given `-p` together with a session ID or a claude.ai/code URL, it creates nothing new and queues a message into that existing session. The flag requires a claude.ai account and isn't available when Claude Code is configured for a third-party provider such as Amazon Bedrock.